**Q: We moved our webhook receiver and left an HTTP redirect at the old callback URL. Will the MCP server follow it?**

A conforming server will not. The MCP Events extension (SEP-3415, 2026-10-05) says that webhook delivery requests MUST NOT follow HTTP redirects. The rule is part of its protection against SSRF (server-side request forgery). Before delivering, the server checks the callback hostname's resolved IP against a blocklist of addresses that are not globally routable, such as `10.0.0.0/8` or `169.254.0.0/16`. A redirect could point at an internal address and so bypass that blocklist.

Register the URL that really accepts the POSTs as the `https` callback URL in `events/subscribe`. If you are writing the server side, make sure that the HTTP client you use for deliveries does not follow redirects.